Hana leads a data team and can see only some of her organization's workspaces. Her spend-by-person report has several lines with no name at all, and she wonders whether the export is broken. She uses the Claude API's Get Cost By Dimension endpoint, `GET /v1/organizations/analytics/cost`, which is in beta and needs `anthropic-beta: analytics-usage-cost-2026-08-24`.

The `group.actor` field, the identity that usage is attributed to, is populated only when `actor` is in `group_by[]`. Even then it is null in these cases:

- The usage has no attributable identity.
- The usage belongs to users or federated identities, and the reader is a member who can see only some workspaces, as Hana is.
- The server cannot render the identity. Distinct identities of this kind each get their own null row.

Multiple null rows are therefore expected, and Hana's script should not discard them as duplicates.